How can you tell that automatic renewal really works on a Claude Enterprise MCP tunnel install using a setup token or your own certificate authority (CA)? One reading of a far-off date can't settle it, because renewal has had no reason to act until 30 days or less remain. Note the date and look again once it falls inside 30 days. A healthy install shows a server certificate expiry roughly 30 days out or further, while a nearer or past one signals failed renewal or expiry.